The network heuristic in `tres-export-3rd-party-contacts`, a skill of the TRES Finance plugin for Claude Code, guesses a blockchain network from an address's prefix and, for some networks, its length. It is best-effort. Under its rules, `KT1` means Tezos (contract), and `tz1`, `tz2` or `tz3` mean Tezos. `T` with 34 base58 characters means Tron. `bc1`, `1` or `3` with 25–62 characters means Bitcoin, `r` with 25–35 characters means XRP Ledger, and `G` with 56 characters means Stellar.